An administrator at a small design agency wants one number: how many Claude tokens the organization has used since the start of September 2026. He would like to get it from a terminal without building anything.

The Claude API's beta endpoint Get Token Usage By Dimension answers this with one call. It needs an API key with the `read:analytics` scope, or an Admin API key, sent as a Bearer token. The minimal request uses `curl -G` and passes only `starting_at`:

```bash
curl -G https://api.anthropic.com/v1/organizations/analytics/usage \
    -H 'anthropic-version: 2026-10-21' \
    -H 'anthropic-beta: analytics-usage-cost-2026-08-24' \
    -H "Authorization: Bearer $ANTHROPIC_API_KEY" \
    -d 'starting_at=2026-09-01T00:00:00Z'
```

With no `group_by[]` and no `time_bucket_width`, one row aggregates the whole range. The `starting_at` value is an inclusive RFC 3339 timestamp, no earlier than 2026-01-01T00:00:00Z and, on the first page, at most 456 days before the current UTC day. Organizations with HIPAA readiness enabled receive a 400 error.